**Design note: which skill identifiers a release tool should store**

Our release tool publishes new versions of existing skills through the Claude API's Create Skill Version endpoint. The `SkillVersion` object that the endpoint returns contains three values that identify something: `skill_id`, `id` and `name`. The tool treats each differently.

**`skill_id` is stored as an opaque string.** It uniquely identifies the skill and fills the path parameter in `POST /v1/skills/{skill_id}/versions`. A value such as `skill_01JAbcdefghijklmnopqrstuvw` invites a fixed-width column or a pattern check. We use neither, because the format and length of skill IDs may change over time.

**`id` is recorded for every release.** It uniquely identifies one Skill Version. Paths address a version by this value, and references pin a version by it, so any part of the tool that needs one exact version keeps the `id` returned by that upload.

**`name` is treated as a constant of the skill.** It is an immutable kebab-case slug. The first upload set it, using the `name` in the SKILL.md frontmatter or the enclosing directory, and every upload after that must resolve to the same slug. The tool therefore compares the upload against the stored slug before sending it, and it offers no rename option as part of a version release.

**File names follow from `name`.** The slug is also the top-level directory of the Skill's mounted files and the base name of a downloaded archive. Code in the tool that refers to the mounted directory or labels a downloaded archive derives that text from `name`, not from `skill_id` or `id`.